A systems administrator at a property management firm sees a nightly Zoom script fail with a four-digit number and wants to know whether the fault is in his credentials. The Zoom plugin's zoom-oauth skill lists the Zoom OAuth errors that point that way. Code 4700, "Token cannot be empty," calls for checking that the Authorization header has a valid token. Codes 4702 and 4704, "Invalid client," call for verifying the Client ID and Client Secret. Code 4706, "Client ID or secret missing," is fixed by adding the credentials to the header or the request params, as in this token-request header:

```
Authorization: Basic {Base64(ClientID:ClientSecret)}
```

Code 4717, "App has been disabled," is different, and the listed solution is to contact Zoom support.